**Claude waits on a job that already finished**

If Claude calls `wait` rather than reporting a completed job, leftover wording may be responsible. With async tools on the Claude Messages API, this can follow a response left out of `messages`: the application merges the final outcome into the call's first running result, and the line saying that the work is in progress stays. The API accepts such a block, but the line can mislead Claude. The correct edit swaps the block for the final result only, carrying over whatever identifies the work, for example the job ID.